A chief information security officer worries that any filter tuned to raise fewer false alarms must be letting more attacks slip past. Doppel's reported results for its Claude-assisted email detection address that tradeoff. As of December 2026, Doppel reported that accuracy on its sealed holdout set had risen from about 90% to 97% in the last month. Benign email flagged as malicious had fallen by about 68%, with no dip in malicious recall, the share of truly malicious email that gets caught. The sealed holdout is a set of examples that models are never tuned against and that Doppel's self-healing system doesn't see. A change that only fits the examples it was shown appears there as a regression. The figures are published in Anthropic's case study on Doppel.